Switching on all four optional members of Claude's browser toolset costs about 880 more input tokens per request. The starting point is about 6,670 tokens on Claude Sonnet 5 or about 6,610 on other supported models, so the totals reach roughly 7,550 and 7,490. That baseline pays for the default member definitions and the tool use system prompt, and it shrinks when `configs` disables members. These figures describe `browser_toolset_20260801`, which is billed under standard tool use pricing.